**Foundry + Fable 5.2 + fast mode. Which parameter?**

No parameter is involved. In Claude in Microsoft Foundry, fast mode for Claude Fable 5.2 has its own model ID. Send your requests to a `claude-fable-5-2-fast` deployment and leave `speed` out of the request. This is available for deployments hosted on Anthropic, so confirm how yours is hosted first.

If you share request-building code with the Claude API, where fast mode is turned on with `speed: "fast"` in the Messages API request, branch on the platform. The Foundry path should pick the fast deployment and omit `speed`, while the Claude API path keeps the setting.